After a week of logging blocked actions from Claude Code's auto mode, Amadou opens the file and sees a jumble: some lines are bracketed labels, some are full sentences, and some are two words. He wants to sort them into groups.

The text comes from the `reason` field of the `PermissionDenied` hook, and its shape shows what kind of denial occurred. When the auto mode classifier reached a verdict, most sessions report the matched policy or rule in square brackets, for example `[Destructive or Unwanted Actions]` or `[Irreversible Local Destruction]`. Verdicts can take other forms too, so brackets are not guaranteed. When the classifier gave no verdict, the string begins with `Auto mode could not evaluate this action and is blocking it for safety`. The text `Classifier unavailable` appears when the classifier model was unavailable or a server check failed or timed out.

Amadou checks for those last two strings first and treats the bracketed entries as verdicts.